Panther's AI agent is powered by Claude in Amazon Bedrock and works inside Panther's cloud security monitoring platform. Anthropic's case study says the agent recognizes patterns that analysts might miss and eliminates the "mental context-switching tax" that analysts bear when they pivot between tools. With that load removed, the case study says, security teams can concentrate on strategic threat hunting and incident response.